An existing link to another Anthropic organization can stall the Amazon Bedrock setup of zero data retention (ZDR) for end customers. The fix turns on your user profiles, whose IDs you send on those customers' requests. When the other organization holds them, request access in AWS again and sign in to that organization this time. When it doesn't, contact your Anthropic account team. The same team is the contact if the Verification Portal shows no terms to accept.